# Questions and answers: mouse and selection in Claude Code fullscreen rendering

The answers below cover the Claude Code CLI's fullscreen rendering mode, which is a research preview.

**Can I move the cursor in my prompt with the mouse?**
Yes. Click anywhere in the text you're typing. Suggestions in the `/` command list and the `@` file list highlight on hover and are accepted with a click.

**Where is the scrollbar in `/mcp`?**
It shows beside a list with more rows than fit, and only while the pointer is over that list. This applies to panels like `/skills`, `/mcp`, and `/plugin`'s Installed list from v2.1.281. Click the track to jump or drag the thumb. From v2.1.286, `↑` and `↓` arrows, where the bar has them, move one row per click and keep scrolling when held.

**Does clicking `↓ N more` pick an item?**
No. From v2.1.286, clicking `↑ N more` or `↓ N more` jumps to that end of the list and chooses nothing.

**Why can't I click `\\server\share\file.ts`?**
Claude Code leaves network (UNC) paths unlinked, since opening one could hand your Windows credentials to the named host.

**I pressed `Esc` and my highlighted text stayed. Is that a bug?**
No. In the normal prompt view, `Esc` does its usual action, such as dismissing a dialog, and preserves the selection. So do `PgUp`, `PgDn`, `Ctrl+Home`, `Ctrl+End`, and arrow, `Home`, or `End` keys held with `Shift`, `Alt`/`Option`, or `Cmd`/`Win`/`Super`. Other keys, including plain arrows, `Enter`, and typed characters, clear it.

**Can `Esc` clear the selection instead?**
Bind it to `selection:clear`, an action with no default key. Any key bound to that action clears the selection, overriding the rules above.